**Q: From what I can tell, claude-plugins-community isn't edited directly and just copies a list that Anthropic keeps elsewhere. Have I got that right?**

Yes. The anthropics/claude-plugins-community README describes the repository as a read-only mirror of the community plugin marketplace. The central file is `.claude-plugin/marketplace.json`, which is the list of community plugins available to install. According to the README, that file is synced nightly from Anthropic's internal review pipeline, so its contents originate in the pipeline and are copied to GitHub. Keep in mind that the repository is deprecated: it will be archived and then deleted, and its README directs users to claude.ai/plugins to find plugins.